**Q: Doing a find-and-replace pass on our C# and Java Claude API code. Which content-class names changed in the latest majors?**

Both SDKs settle on `MessageContentParam` as the name of the class that holds a message's content.

In C# v13, `MessageParamContent` is renamed `MessageContentParam`, and `BetaMessageParamContent` is renamed `BetaMessageContentParam`.

In Java v3, the nested `MessageParam.Content` moves out to the top level as `MessageContentParam`, with a `Beta` prefix in beta. Its method names shift too: the `BlockParams` part (`BetaContentBlockParams` in beta) turns into `ContentBlockParams` in `ofBlockParams`, `blockParams()`, `isBlockParams()`, `asBlockParams()` and the visitor's `visitBlockParams`. For example, `isBlockParams()` is now `isContentBlockParams()`.

Check system messages by hand: they have a content class of their own, `SystemMessageParamContent` in C# and `SystemMessageParam.Content` in Java.